Follow-up questions are where Hebbia's users iterate quickly on a document analysis, so response speed matters there. "Customers want the best answer in the fastest amount of time," noted Product Manager Divya Mehta. She said that Hebbia can load responses instantly at the moment a user asks such a question, and she attributed this to Claude's prompt caching, which Hebbia applies to documents that stay the same between requests.